`bash_code_execution_result` is the type of the `content` object inside a `bash_code_execution_tool_result` block, which follows each Bash call from the Claude API's code execution tool. It has four fields: `stdout`, `stderr`, `return_code`, and `content`. The call itself is a `server_tool_use` block named `bash_code_execution` with the command in `input.command`, and the result's `tool_use_id` equals the call's `id`.

```json
{
  "type": "server_tool_use",
  "id": "srvtoolu_01B3C4D5E6F7G8H9I0J1K2L3",
  "name": "bash_code_execution",
  "input": {"command": "echo done"}
},
{
  "type": "bash_code_execution_tool_result",
  "tool_use_id": "srvtoolu_01B3C4D5E6F7G8H9I0J1K2L3",
  "content": {
    "type": "bash_code_execution_result",
    "stdout": "done\n",
    "stderr": "",
    "return_code": 0,
    "content": []
  }
}
```